**Which API gives adaptive thinking on Foundry or Google managed hosting?**

Developers who look for adaptive thinking (per-request reasoning depth chosen by Claude) under Managed Agents will find it listed on the Claude API, Claude Platform on AWS and Claude Models on Google Cloud (Anthropic managed). No such entry exists for Microsoft Foundry, whether hosted on Anthropic or on Azure, or for Claude Models on Google Cloud (Google managed). On those three options, the listed route to the feature is the Messages API.